Ingrid supports the engineering team's laptops, and a new hire messages her: "A browser tab popped up with a code while I was logging in from VS Code. Do I just press continue?"

Her answer is to check first. During Claude apps gateway sign-in from the Claude Code VS Code extension, a page opens in the browser showing a code, and the chat panel shows one too. The new hire compares the two. Matching codes mean it is fine to continue and sign in with the work account. Different codes mean the hire should close the page and tell the administrator rather than proceed.

Ingrid also notes that this sign-in from the chat panel requires Claude Code v2.1.316 or later, with the gateway URL already set on the computer.